An advisor result's `stop_reason` describes the advisor sub-call, the separate inference run when an executor model consults its advisor model through the Claude Messages API's beta advisor tool. Its values match those of the top-level Messages API `stop_reason`. Typically it reads `"end_turn"`, and it reads `"max_tokens"` when the advisor reached the cap. Both `advisor_result` and `advisor_redacted_result` carry it, but only if the advisor tool definition sets `max_tokens`.